**`updated_fields` on a knowledge document update**

`updated_fields` is an optional array of strings on the `claude_security_knowledge_document_updated` activity, which the Claude Compliance API returns from `GET /v1/compliance/activities` when a Claude Security scan project's knowledge document is changed. The array lists the parts of the document that changed: "content" for its text and "name" for its name. Events that did not record which parts were changed have the array empty or omit it. An excerpt for a text edit:

```json
{
  "type": "claude_security_knowledge_document_updated",
  "updated_fields": ["content"]
}
```